**Token accepted, domain and certificate still untested**

A freshly started Docker Compose install of a Claude Enterprise MCP tunnel has two separate things to confirm. Whether the domain and the certificate are right can be shown only by having Claude call one of the MCP server's tools through the tunnel. Whether Anthropic took the connect token can be read from the log of the `tunnel-client` service. The lines to look for there name your routes, for example `docs`, and contain the text `relay authenticated`.